**Our deployment pipeline should set up and retire workspaces on Claude Platform on AWS, but I don't want its role able to call models. What permissions should it get?**

Give the CI/CD role an IAM policy that allows the five workspace management actions and nothing else:

```json
{
  "Version": "2012-10-17",
  "Statement": [
    {
      "Effect": "Allow",
      "Action": [
        "aws-external-anthropic:CreateWorkspace",
        "aws-external-anthropic:GetWorkspace",
        "aws-external-anthropic:ListWorkspaces",
        "aws-external-anthropic:UpdateWorkspace",
        "aws-external-anthropic:ArchiveWorkspace"
      ],
      "Resource": "*"
    }
  ]
}
```

With this policy the role can create, read, list, update and archive workspaces. It receives no inference permissions, because neither `CreateInference` nor `CreateBatchInference` appears in the action list. Leave `Resource` as `"*"`: `CreateWorkspace` and `ListWorkspaces` are account-scoped and aren't granted through a workspace ARN.